**When clients may reconnect after a storage change**

Two checks gate the return of clients to a Docker Compose stack of self-hosted Claude Managed Agents: a passing file store test in the server log, and `sessions get their files under /mnt/session` in `docker compose logs sandbox`. Before that, clients stop, no session may be `running`, and you pause so idle sandboxes save memory store files. The pause is `CMA_SANDBOX_MAX_IDLE` plus 1 minute, or 2 minutes with the variable unset. The restart follows:

```bash
docker compose stop sandbox
docker compose up -d --force-recreate cma-server sandbox
```

Repeat all of it whenever the Files API (preview) setting `files.store` changes.